**Q: I used `@claude review always` on a pull request. How do I turn it off without triggering yet another review?**

Use the stop command that Claude Code 2.1.307 added to Code Review:

```
@claude review stop
```

It ends the `@claude review always` subscription on that pull request and does not start a new review. Two other words are accepted in place of `stop`, namely `off` and `pause`, so `@claude review off` and `@claude review pause` work too. The Claude Code changelog lists the three together with a single effect, which is ending the `always` subscription on the pull request.